**`match` on a federation rule**

`match` (type `BetaFederationRuleMatch`) holds the conditions that a verified JWT must satisfy before a Claude API federation rule (beta) applies. It needs at least one of `subject_prefix`, `claims` or `condition`. A wildcard-only `subject_prefix` such as `*` does not count. Neither does `audience` by itself, nor an `iss` entry in `claims` that equals the issuer's own `issuer_url`. Every populated matcher field has to pass.

```json
"match": {
  "claims": {
    "event_name": "push",
    "ref": "refs/heads/main",
    "repository_id": "123456789",
    "repository_owner_id": "987654321"
  }
}
```